A historical society's researchers split long transcribed archives into pieces before working through them. Their administrator, Gideon, wants to offer them a roomier option alongside the usual one.

In Claude Desktop on third-party (3P), setting `supports1m: true` on an entry of `inferenceModels`, the key that lists the picker's models, adds a second picker entry. Its name ends in **1M**, with **1M context window** beneath it. On Amazon Bedrock, Gideon could write:

```json
{
  "inferenceModels": [
    { "name": "us.anthropic.claude-opus-4-6-v1", "supports1m": true }
  ]
}
```

He first confirms that his deployment accepts 1M-token requests for that model. The field should be set only in that case, because otherwise requests from the 1M entry fail at the provider. IDs recognized as having a native 1M window, such as `us.anthropic.claude-opus-5`, don't need the field.